**Labelling a tool for people versus explaining its purpose in MCP**

Suppose an MCP (Model Context Protocol) client wants to show users a readable label such as "Calculator" for the tool `calculator_arithmetic`. The display name for that purpose comes from the tool's `title` field. A fuller account, saying what the tool does and in which situations to use it, belongs elsewhere, for example "Perform mathematical calculations including basic arithmetic, trigonometric functions, and algebraic operations". That longer text goes in `description`. Both fields are part of the tool objects that a server returns from `tools/list` in MCP version 2026-07-28.